A marketing agency's monitor groups credential activity for Claude in Slack by configuration package. It fails on some token renewals that name no package, and it raised a deletion alarm when a colleague merely signed in again.

Both behaviors come from how Claude Tag's Activity Feed records sign-in credentials in a Bundle. For an `oauth2_authorization_code` credential, a sign-in or an automatic renewal records `ccr_agent_proxy_credential_rotated` without a Bundle ID, and the credential's `id` stays the same. The monitor should group these by `credential_id` and tolerate a missing Bundle ID, normally found in `profile_id`.

An `mcp_oauth` credential works differently. Its sign-in appears as the creation of one credential and the deletion of another, so the alarm should look for an accompanying creation before treating a deletion as lost access.

The Claude Tag API is in beta and available only to Claude Enterprise organizations.